**C#, Claude API. Want a typed object back, don't want to hand-write JSON schema. How?**

Call the generic `Create<T>()` overload on `client.Messages` and give it a plain class or record as the type. This is the C# SDK's route to structured outputs, which make Claude's response follow a JSON schema. The SDK derives that schema from your type, transforms it, and parses each text block of the response back into the type.

```csharp
using Anthropic;
using Anthropic.Models.Messages;
using Anthropic.Services;

var client = new AnthropicClient();

var response = await client.Messages.Create<ContactInfo>(new MessageCreateParams
{
    Model = Model.ClaudeOpus5_6,
    MaxTokens = 1024,
    Messages = [
        new UserMessageParam { Content = "Extract the contact: John Smith (john@example.com)" }
    ],
});

public record ContactInfo
{
    public string Name { get; set; } = "";
    public string Email { get; set; } = "";
}
```

Calling `Parsed()` on a block in `response.Content` gives you the parsed value.